Leo trains a sales team and plans a workshop where everyone packages a proposal routine into a skill of their own in Claude. He also hopes to demonstrate skills that come from a connected service. Before booking the room, he asks IT whether either is permitted.

IT finds both answers in the Claude Compliance API, through `GET /v1/compliance/organizations/{organization_id}/settings`. The boolean `user_skill_creation_enabled`, shown to admins as "User-created skills", reports whether members can upload or create their own skills and plugins in Claude. It does not apply to Claude Code skills and plugins stored on a member's computer. The boolean `skills_over_mcp_enabled` reports whether members can use the skills that connectors serve.

Limits from a member's role are not reflected in these values, which describe the organization as a whole.